**Some versions in our memory store are redacted and nobody on my team remembers doing it. Could the agent have redacted them itself?**

It could not, because agents do not have a redact capability. To find who did it, read `redacted_by` on the `memory_version` objects returned by List Memory Versions, the Claude API's beta endpoint for a memory store's history. The field names whoever redacted the version and is `null` on versions that have not been redacted.

In practice the value is always one of three actor types: an `api_actor` (a direct API caller, identified by `api_key_id`), a `user_actor` (a human, identified by `user_id`), or a `service_account_actor` (a workload, identified by `service_account_id`).